**Giving an organization plugin a readable label**

Capital letters and spaces don't fit the naming rule for plugins distributed through a Claude Team or Enterprise organization marketplace. Names are limited to 64 characters and are written as lowercase, hyphen-separated words, so `Deployment Tools` has to become `deployment-tools`. By default, that slug is also what members see in the catalog. An author who wants a friendlier name shown there sets the plugin's `displayName`.